`${CLAUDE_PLUGIN_ROOT}` is the variable that the plugin-structure skill of plugin-dev (GitHub repository anthropics/claude-plugins-official) uses for portable path references in Claude Code plugins. The skill's standard example, the `code-quality` plugin, uses it in the `lint` command to run a script bundled in the plugin's top-level `scripts/` directory:

```bash
bash ${CLAUDE_PLUGIN_ROOT}/scripts/run-linter.sh
```

The line appears under "Implementation" in `commands/lint.md`.